To see the registry entry for Seedance 2.0 Image-to-Video, the output of the QuickDesign CLI's model list can be filtered by slug with `jq`:

```bash
quickdesign video models | jq '.data[] | select(.slug=="seedance-2.0-i2v")'
```

To find out what the model costs, the `cost` subcommand is used:

```bash
quickdesign cost seedance-2.0-i2v -d 12 -r 1080p
```

Both commands come from the QuickDesign skill's model card for `seedance-2.0-i2v`, which offers them for reference.